# Support thread: an agent that stopped using element references

**Developer:** We run Claude Opus 5 with the browser use tool (`browser_toolset_20260801`) against an order list with thousands of rows. Elsewhere it clicks element references like `ref_3`. On this list it takes screenshots and clicks coordinates. Is our executor broken?

**Support:** Probably not. Does the list render only the visible rows?

**Developer:** Yes, it's virtualized.

**Support:** That explains it. Element references are best-effort, and highly dynamic pages might not expose stable ones. Virtualized lists are one case; canvas-rendered interfaces and pages that re-render on scroll are others. Claude Opus 5 switching to screenshots and coordinate clicks there is the expected fallback.

**Developer:** We tried `read_network` to see the request that fills the list. It wasn't there.

**Support:** `read_network` and its console counterpart `read_console` depend on your browser automation. Their reporting starts when that automation attaches to the tab, and it includes only what the automation can capture. A request that fired before attachment won't appear.

**Developer:** Some coordinate clicks also miss. Is there advice for that?

**Support:** Look at the computer use tool's guidance, because it applies to browser executors as well. Vision accuracy is a limitation that browser use carries over from computer use, along with latency and prompt-injection risk. The relevant topics are optimizing performance with prompting, managing screenshot history, and the implementation best practices: action delays, action validation and logging.

**Developer:** We have no action validation yet. We'll add it, plus logging.